After adding one new capability to a customer-support assistant for a bike shop, a developer found that it could no longer look up orders. Her update had listed only the new tool, on the assumption that it would be appended to the existing ones.

In Claude Managed Agents, an agent update (`POST /v1/agents/{id}`) replaces the array fields `tools`, `mcp_servers` and `skills` wholesale. Nothing is merged: the list sent becomes the entire list. To add a tool, she sends `tools` with every existing entry plus the new one. Leaving an array field out of the request preserves it.

Emptying a field on purpose takes `null` or `[]`. This body removes all skills and MCP servers from the agent while leaving `tools` untouched:

```json
{
  "skills": [],
  "mcp_servers": null
}
```